Keeping the original messages is necessary in one particular outcome of automatic summarization on the Claude Messages API: the case where no summary gets generated. Nothing in the conversation is compacted then, and the API ignores the empty block it returned. An application using threshold compaction, the beta feature behind header `compact-2026-01-12` and edit `compact_20260112`, recognizes this outcome by a `compaction` block whose `content` equals `null`.